**A coworker claims we have to add caching ourselves if we move our agent to Claude Managed Agents, otherwise long sessions get slow and expensive. True?**

Your coworker is mistaken. Prompt caching is one of the features that come built into Managed Agents sessions. A session is a stateful interaction, so its history repeats as the conversation grows, and those repeated historical tokens are cached. The effect is lower processing time and lower cost.

If you want a single number for the saving, there isn't one: the price of a cache read differs by model. To see what a particular session has consumed, fetch it and look at its cumulative `usage` object, which includes token counts and `list_cost`, the consumption priced at public list rates.